The ip-clause-review skill, part of the ip-legal plugin in Anthropic's claude-for-legal repository, uses a door analogy to explain why ambiguous IP clauses should be flagged for attorney review. According to the skill, an unresolved IP allocation that gets signed is a "one-way door," and the error surfaces in diligence, financing, or litigation. Flagging an ambiguous clause that turns out to be fine is described as a "two-way door."